**`MyDelegate` and its string protocol**

`MyDelegate`, the sample delegate in the Zoom plugin's Windows Video SDK command channel example (Anthropic's knowledge-work-plugins repository), demonstrates a simple string protocol. In `onSessionJoin()` it broadcasts the greeting `hello` to all participants. A `ping` command is answered with `pong`, sent only to the sender. Prefixed commands are detected with `cmd.find(L"action:") == 0`, and `cmd.substr(7)` supplies the action.

```cpp
void onSessionJoin() override {
    m_cmdHandler->SendToAll(L"hello");
}
```

```cpp
if (cmd == L"ping") {
    m_cmdHandler->SendToUser(sender, L"pong");
}
else if (cmd.find(L"action:") == 0) {
    std::wstring action = cmd.substr(7);
    ProcessAction(action);
}
```